**Q: I've always assumed two or three examples in a Claude prompt is about the most that's useful. Does prompt caching change anything there?**

According to Anthropic, a handful is not the limit. Developers often include only a few examples in a prompt, but Anthropic says that with prompt caching you can get even better performance by including dozens of diverse examples of high-quality outputs. Both qualifiers matter: the examples should be varied and of high quality.

Prompt caching caches frequently used context between API calls, and Anthropic lists detailed instruction sets as one of its use cases. By that it means extensive lists of instructions, procedures and examples shared with Claude to shape its responses.